**Reducing the seat allocation on a Claude Team plan**

Reducing the seat allocation lowers the total number of seats on a Claude Team plan and requires an Owner or Primary Owner account.

1. Go to Organization settings > Organization and access.
2. If needed, remove or reassign members to free the seats.
3. Click "Manage" under Total seats.
4. Click "Add or change seats" in the Seat breakdown modal.
5. Click "-" next to the seat type, then "Next."
6. Check the confirmation box and click "Confirm & purchase."

The change applies at the next renewal (the annual renewal date for annual plans), and submitting it brings no prorated refund.